**Q: New here. A tutorial told me I need an "API key" for Claude and mentioned some Console. What is that, and is it the same as the chat app?**

The Claude Console is Anthropic's developer platform, and it's where API keys come from. It provides those keys along with access to Claude models so that you can build applications and integrations. It isn't the chat app. Chatting with Claude on the web, desktop, or mobile is the side that Claude paid plans cover, and those plans are a separate product from the Console. To follow your tutorial, set up Claude Console access. Expect the Claude API usage to be billed separately from any paid Claude plan that you have.